`IMeetingService` in the Zoom Meeting SDK exposes several Windows-only getters for streaming, questions and language, listed in the Zoom plugin's hierarchy guide in Anthropic's knowledge-work-plugins repository. `GetMeetingLiveStreamController()` leads to live streaming and `GetMeetingQAController()` to webinar Q&A. `GetMeetingInterpretationController()` leads to interpretation, `GetMeetingSignInterpretationController()` to sign language and `GetMeetingClosedCaptionController()` to closed captions. Each is a single step from the service.